A consultant who runs security programs for a hospital supplier asks a practical question before adopting anything new: if his company's Phished account is connected to Claude, will he only be able to do a few chosen things, or can he actually run the account from there?

Phished's listing in the Claude Marketplace answers this for its MCP server, the component behind the Phished connector. According to Phished, the server lets a user connect directly to their Phished tenant, meaning their own organization's Phished environment, and control it. Phished states that the user has access to all endpoints in its API, and says this allows them to "basically control Phished directly from your local Claude instance." The breadth of access is Phished's claim, and it rests on that full API coverage. For the consultant, it means the connection is meant for operating the tenant, including creating and deleting items.